**Finding the C# method for an SSE or JSONL response**

SSE and JSONL responses from the Claude API generally map to methods in the Anthropic C# SDK that deliver chunks one after another. An application can begin working on the first chunk while later ones are still on the way. Locating these methods comes down to a naming rule that holds even where no non-streaming counterpart exists: the name always ends in `Streaming`.